`anthropic.BetaFallbackParam` is the Claude Go SDK struct whose `Model` field names a server-side fallback model, the model that re-serves a request after a policy decline. For a Claude Fable 5.2 (`claude-fable-5-2`) request backed by Claude Opus 4.8, it holds `anthropic.ModelClaudeOpus4_8` and sits in the `OfBetaFallbackArray` slice of `Fallbacks`. The `anthropic.AnthropicBetaServerSideFallback2026_07_01` beta has to accompany it. `Fallbacks` is documented only for the Claude API and Claude Models on Google Cloud (Anthropic managed).

```go
Fallbacks: anthropic.BetaFallbacksParamUnion{OfBetaFallbackArray: []anthropic.BetaFallbackParam{{Model: anthropic.ModelClaudeOpus4_8}}},
```